**Q: I never set effort on my Messages API calls to Claude Fable 5.2. Which level am I getting, and what does it cost next to the cheap end?**

You're getting `high`, the default effort for Claude Fable 5.2 on the Messages API. Effort is the setting that trades cost for intelligence. Anthropic ran Claude Fable 5.2 alone on its internal agentic-coding benchmark, 370 repository tasks graded by the repositories' own tests, with these results:

- At `high`, it scored 93.5% for $5.39 USD per attempt.
- At `low`, it scored 88.9% for $1.05 USD per attempt.

Each level had one attempt per task. The costs are list prices, metered the way a customer's organization is, with prompt caching in the agent loop.